**Zoom RTMS status codes in the Zoom plugin's manual WebSocket example**

`STATUS_OK` (0) is the Zoom RTMS status code for success. The manual WebSocket example in the partner-built Zoom plugin (anthropics/knowledge-work-plugins) lists five failure codes beside it: `STATUS_INVALID_SIGNATURE` (3), `STATUS_DUPLICATE_SIGNAL_REQUEST` (8, a duplicate signaling connection), `STATUS_DUPLICATE_MEDIA_DATA_CONNECTION` (16, a duplicate media connection), `STATUS_INVALID_RTMS_SESSION_ID` (40) and `STATUS_INVALID_MEDIA_TRANSCRIPT_SROUCE_LANGUAGE` (43, an invalid transcript source language, with "SROUCE" spelled that way). This list is partial, and the example points to its Data Types reference for the full set. Its handshake handlers test the value as shown:

```javascript
if (msg.status_code === 0) {
  console.log('Signaling handshake success');
} else {
  console.error('Signaling handshake failed:', msg.status_code);
}
```